An EU default workspace affects how a Sign in with Claude app (beta) reaches Anthropic's review. The Claude Console sends reviews only from an organization's default workspace, and when that workspace is in the EU, the Console can't send either the app or a change to it. The way forward is to contact Anthropic support at https://support.claude.com/en/articles/9015913-how-to-get-support.